A developer of a recipe-writing assistant on Claude Managed Agents has just added text that appears on screen as it is generated. Because those fragments are temporary, he assumes the conversation vanishes once the browser tab closes, and he plans no cleanup step for old test runs.

That assumption is wrong. The fragments are event deltas (beta), a preview layer on top of a session, and sessions are stateful resources. A session's transcript persists until you delete it.

Managed Agents, event deltas included, is not eligible for ZDR (zero data retention). The one exception is self-hosted Managed Agents under Legacy ZDR. Turning previews on with `event_deltas[]` does not alter this status.

If he wants the old test transcripts gone, he has to delete them himself, since closing the page or the stream does not remove them.